**Sessions that won't start behind a strict firewall**

Computers at a manufacturing plant sit behind a firewall that blocks most downloads. Claude Desktop had kept working there on an old copy of Claude Code, but after the app was updated, sessions stopped starting.

For third-party (3P) deployments, Claude Desktop v19.28495.1 (2026-12-15) changed sessions to no longer start on a Claude Code older than 2.1.308 when the app can't download the current one. The plant's copy was below that version, and the network blocked the newer download.

The plant's IT technician has two fixes. She can allow `downloads.claude.ai` on the network, or she can use the offline installer on macOS and Windows. For the Windows machines on the shop floor, where she doesn't want to change the firewall, she picks the offline installer.